Marta, an IT technician at an architecture firm, gets a ticket: a designer says Claude learned his drawing conventions during weeks of work on one building job, yet the notes folder that Marta checks on his laptop never changes. The firm runs Claude Desktop on third-party (3P), the deployment that keeps conversations and settings on the device.

She is looking in the wrong folder. The designer's tasks run inside a project, and each project keeps its own memory here:

```
local-agent-mode-sessions/.../spaces/<projectId>/memory/
```

Tasks inside a project, scheduled tasks included, read and update that project memory. They don't change the files under `local-agent-mode-sessions/.../memory/memory/`, which is the folder Marta had open. To see the notes that the designer's tasks saved, she should check the `spaces/<projectId>/memory/` folder of that project.